`openshell sandbox delete` is how the NVIDIA OpenShell quickstart for Claude Managed Agents removes its sandboxes, which are never removed automatically. A stopped sandbox keeps `/workspace` for its session's next message. Once no session is live, this command deletes all of them together with their logs:

```sh
openshell sandbox delete $(openshell sandbox list --selector app=shs-openshell --names)
```

If no sandboxes are left, it stops with `required arguments were not provided`, a harmless error.